An engineering manager has been given a few hours a week per developer to give back to the open standard his product depends on, the Model Context Protocol (MCP). His team has mixed skills, and he wants to know what kinds of participation exist before he assigns anyone.

The MCP roadmap (last updated 2026-11-16) names four routes:

1. Join a Working Group or an Interest Group.
2. Propose a Specification Enhancement Proposal (SEP), or comment on one.
3. Start an experimental extension.
4. Contribute directly to the specification, SDKs, or tooling.

The routes suit different people. A developer who likes discussion can join a group, one who has a protocol change in mind can read the SEP guidelines and open a proposal, and one who prefers code can follow the contributing guide. The experimental route under SEP-2133 is open to any Working Group or Interest Group.